**Of the incidents eSentire escalated, how did the outcomes break down?**

Anthropic's case study covers 12 months of production on eSentire's Claude-powered Atlas platform, with nearly 10,000 escalated incidents across more than 1,400 customers. Of those, 31% were blocked before execution and 18% were attempted attacks that failed. The largest share, 36%, were identity compromises that were detected and remediated before attackers accessed business data. Another 14% were device compromises in which eSentire's security operations center (SOC) detected the activity, isolated the host, and drove remediation.